**Q: If I load a smaller Claude model up with enough background files and a really detailed prompt, doesn't it basically turn into the bigger one?**

No. You can give any Claude model context and you can steer it, but its overall knowledge base and capabilities are set. Picking among Fable, Opus, Sonnet and Haiku decides how much capability you have to work with, which means the knowledge, reasoning and judgment Claude brings to the job. Good files and a clear prompt still matter, and they are the first thing to check when a result disappoints. If the inputs are sound and raising the effort level doesn't close the gap, switch to a more capable model.